Urgency is one dimension of the score that the lead-triage skill in Anthropic's small-business plugin gives each HubSpot lead. It draws on lead age, stage duration and notes containing "urgent / ASAP / deadline / budget approved". The keyword check requires actually fetching the note bodies through the contact → notes association, following the "Fetch note bodies" part of reference/hubspot-scoring.md. A note count alone cannot fire the check.